**Decision guide: share a Claude skill or publish it to the organization?**

Members of a Claude Team or Enterprise organization have two ways to pass a skill (a package of specialized knowledge and workflows for Claude) to other people. Each has its own button and depends on its own setting.

**Use "Share" to hand the skill to colleagues.** The recipient finds it in the Shared with you section of their skills list. The button depends on two toggles that an owner manages in Organization settings > Skills: Skill sharing and, on Enterprise plans only, sharing with groups. While neither toggle is on, no "Share" button is shown. In organizations with custom roles, your role also needs the Share skills with groups capability.

**Use "Publish to org" to publish the skill to the organization.** An owner must have turned publishing on, and the skill must be your own work. Where the skill came from decides whether it qualifies:

| Origin of the skill | Can you publish it? |
|---|---|
| You created it | Yes, if publishing is turned on |
| Someone shared it with you | No |
| Anthropic built it in | No |
| You installed it from your organization's library | No |

**When "Publish to org" is absent,** start with the question of who made the skill. If it falls into one of the three "No" rows, the missing button is expected. If you created the skill, the organization's Publishing setting may be turned off, and the organization owner is the person to check with. The owner is also the contact when the option to share doesn't appear.